On his MacBook, Jamal tries to create a signing key so that he can publish a podcast-search Model Context Protocol (MCP) server under his domain. The terminal answers `Algorithm Ed25519 not found`.

He is setting up DNS authentication for the official MCP Registry (currently in preview), whose Ed25519 codepath requires OpenSSL 3.0 or later. The system `openssl` binary on macOS is LibreSSL, which does not implement Ed25519 in `genpkey`. Jamal installs OpenSSL 3 and calls it by its full path:

```bash
brew install openssl@3
/opt/homebrew/opt/openssl@3/bin/openssl genpkey -algorithm Ed25519 -out key.pem
```

That path is for Apple Silicon; on an Intel Mac it is `/usr/local/opt/openssl@3/bin/openssl`. The full path replaces `openssl` in each of the Ed25519 key commands. If he would rather install nothing, the ECDSA P-384 codepath works on LibreSSL.